A newly hired sales rep at a payroll company opens a shared file about a rival and cannot tell when it was written, who the rival sells to or how it charges. She has a prospect call in twenty minutes.

The battlecard format in the competitive-brief skill, part of Anthropic's marketing plugin, puts that information at the top. A battlecard is a one-page competitor reference for sales and marketing teams. Its Header gives the competitor's name and logo, the last updated date and the competitive win rate, if that rate is tracked. The Quick Overview follows with four items: what the competitor does in one sentence, its target customer, a summary of its pricing model and key recent developments.

A card built this way would have shown the rep its age and the rival's basics before she read anything else.